No checking and no marking fall to you if Anthropic has said that your customers apply to it directly. Otherwise, where eligibility is required, a company serving Claude would verify each customer on its own systems and mark that customer's user profile (the API record identifying their requests) as eligible. Storage differs too, since the bucket and key belong to each individual customer instead of to you. This is the direct-application case of Enterprise Frontier Safeguards (EFS), which is in beta for customer traffic.